**Where an added file appears in the session container**

By default, a file attached to a Managed Agents session through the Claude API is mounted in the container at `/mnt/session/uploads/<file_id>`, so the path ends with the file's ID. A developer who prefers a location such as `/uploads/receipt.pdf` can supply one, using at least 1 and at most 4096 characters. In the beta Add Session Resource request (`POST /v1/sessions/{session_id}/resources`), the field for this is `mount_path`, which may be omitted and is typed as string or null.